**Where does `CLAUDE_CODE_DISABLE_SHIP` go if I want my whole team covered, versus only me?**

The variable, which turns off Claude Code's built-in `/ship` and `/steward` commands in v2.1.331 or later, is set with an `env` entry that can live in two places. For yourself, add it to your user settings file. For a team, add it to the project's `.claude/settings.json`, where it applies to everyone who starts sessions in that project's top folder. The entry is identical in both files:

```json
{
  "env": {
    "CLAUDE_CODE_DISABLE_SHIP": "1"
  }
}
```

Note the condition on the project file: it covers sessions started in the top folder. Restart Claude Code after adding the entry.